`/emails/mailboxes/{email}/messages` is the Zoom Mail API path that lists emails from a mailbox with GET and creates a new email with POST. Sending out an email uses a separate endpoint that ends in `/send`. The Mail reference of the partner-built Zoom plugin for Claude lists the three operations under the Messages tag:

```
GET  /emails/mailboxes/{email}/messages        list_emails
POST /emails/mailboxes/{email}/messages        create_email
POST /emails/mailboxes/{email}/messages/send   send_email
```